**Wiring identity, config, secrets and health checks for the gateway pod**

On Amazon EKS, a Claude apps gateway pod has to know which identity to run as, where its configuration and secrets are, and how it reports readiness. In the AWS working example, readiness is probed with `GET /readyz`, secrets appear under `/secrets`, and a ConfigMap supplies the `gateway.yaml` configuration file. The pod's identity is the `gateway` service account, selected with `serviceAccountName: gateway`. Three ordinary Kubernetes objects make up the whole deployment: a Deployment, a Service and an Ingress.